**Weird one: creating a Managed Agents session gives me a 400, but my scheduled deployment with the same agent starts fine and then `web_fetch` comes back empty for one site. Why?**

Compare the tool's `allowed_domains` with the environment's `allowed_hosts`. In Claude Managed Agents (beta), when the environment is `limited` and an enabled web tool lists a domain outside `allowed_hosts`, session creation fails with a 400 error. A session update that adds such an entry fails the same way.

Deployments behave differently. A session that a deployment starts, whether on its schedule or through a manual run, gets created regardless. The tool then returns nothing from hosts outside `allowed_hosts`, which matches your symptom.